Spend caps at every level were already in place before July 2, 2026, as were effort controls, access and model routing, and a usage analytics dashboard that came with exports and an Analytics API. Anthropic named these as the controls it already offered when, on that date, it built on them with richer analytics and more granular cost controls for Claude Enterprise.